A junior developer has a working chain of AI agents that sorts invoices step by step and is tempted to add simultaneous agents and a review loop because they sound more advanced. Anthropic's article "Common workflow patterns for AI agents—and when to use them" (March 5, 2026) says its best advice is to start with the simplest pattern that works and match pattern complexity to actual requirements. If a sequential workflow, which runs tasks in a fixed order, handles the use case, parallelization shouldn't be added. Parallel processing belongs only where concurrent execution provides clear benefits. Evaluator-optimizer loops, in which one agent generates and another evaluates, should be implemented only if they improve output quality in a measurable way, and skipped if first-attempt quality is good enough. The invoice chain can stay as it is.